**Q: What do I need to set in the environment to run the research-agent container from claude-cookbooks, and how do I keep its data between runs?**

Only one environment variable is required by the container in `claude_agent_sdk/hosting/`: `ANTHROPIC_API_KEY`. Among the optional ones, two have defaults:

- `MODEL` defaults to `claude-sonnet-5-5`.
- `CLAUDE_CONFIG_DIR` defaults to `/data`.

For persistence, mount the directory that `CLAUDE_CONFIG_DIR` points to, which is `/data` unless you change it. The `hosting/` directory includes a `.env.example` file covering `ANTHROPIC_API_KEY` and `MODEL`. A third optional variable, `AGENT_AUTH_TOKEN`, turns on bearer-token checks for the `/sessions/*` routes.